**M2Immo in the Claude marketplace: an overview**

M2Immo is a plugin in the Claude marketplace for people looking at new-build property in France. Its listing describes it as a way to search and compare new-build homes and land offered by M2's partner developers. Four actions are named: filtering the offers, comparing them, checking availability and requesting a callback.

The plugin is made of three parts. One is a connector called M2immoneuf, which connects to app-promoters.m2agent.co. The other two are skills, both with French names and French descriptions: comparer-programmes-et-lieux and consulter-le-catalogue. Each skill works on the M2Immoneuf catalogue.

The names are close and easy to mix up. M2Immo is the plugin as a whole. M2immoneuf, with a lowercase "i", is how the connector is listed. M2Immoneuf, with a capital "I", is the spelling that the skill descriptions use for the catalogue of properties.

Of the two skills, consulter-le-catalogue matches the plugin's overall description most closely. Its French description reads: "Rechercher, comparer et vérifier des logements neufs et terrains en France dans le catalogue M2Immoneuf, jusqu'à la mise en relation client." In English, it searches, compares and checks new-build homes and land in France within the catalogue, and it goes as far as putting the client in contact. It covers both of the property types that the plugin advertises, homes and land.